A technology journalist is writing a short history of AI coding tools and needs a timeline of how long these agents could work on their own.

Trend 3 of Anthropic's 2026 Agentic Coding Trends Report, titled "Long-running agents build complete systems," gives three stages. Early agents handled one-shot tasks that took a few minutes at most, such as fixing a bug, writing a function or generating a test. By late 2025, according to the report, AI agents were producing full feature sets over several hours. The third stage is a prediction: in 2026, agents will be able to work for days at a time and build entire applications and systems. The report expects minimal human intervention at that stage, focused on strategic oversight at key decision points.